**I'd like Claude to work against our staging setup in GitHub Actions, so it needs a few environment variables. How do I hand those over in the Claude Code Base Action?**

Pass them through the `settings` input as JSON, with the variables inside an `"env"` object. The Claude Code Base Action's README shows this for a staging deployment:

```yaml
- name: Run Claude Code with custom environment variables
  uses: anthropics/claude-code-base-action@beta
  with:
    prompt: "Deploy to staging environment"
    settings: |
      {
        "env": {
          "ENVIRONMENT": "staging",
          "API_URL": "https://api-staging.example.com",
          "DEBUG": "true"
        }
      }
    claude_args: '--allowedTools "Bash(git:*),Read,Glob,Grep"'
    anthropic_api_key: ${{ secrets.ANTHROPIC_API_KEY }}
```

Each key in `"env"` is a variable name. The example writes every value as a string, including `"true"` for `DEBUG`.